**Q: How is a `/pre-meeting` prep document laid out in Claude for Financial Advisors?**

The plugin's fictional sample, "Quarterly Review Prep — Jordan & Casey Miller", shows the layout that the `/pre-meeting` skill produces. Two unnumbered parts come first: an Executive Summary, which is a short paragraph on where the household stands and what the meeting is likely to turn on, and a Data Note, which records the data's origins and as-of dates. Numbered sections follow, beginning with these five:

1. Client Snapshot
2. Relationship Signals
3. Since We Last Met
4. Portfolio Review
5. Planning Opportunities

The sample continues with a Proposed Agenda, Talking Points & Anticipated Questions, and an Action Items Draft.